A customer's request for a quote (RFQ) reaches a plant in no standard format, so the skill that reads it and the skill that quotes it need one agreed shape between them. In the claude-for-manufacturing plugin, kept in the anthropics/claude-plugins-official repository, `customer-inquiry-intake` produces that shape and `quote-build` reads it, as part of Chain 1 (RFQ to quote). A sample YAML form for the fictional "Example Aerospace" illustrates it with a single line that can be quoted even though one requested tolerance violates a plant constraint. The document that fixes this shape is the intake form contract, version 7.